Event planner Joon has a routine with Claude: ask for a sponsor deck, reply "make it less generic," reply "now fix the colors," and repeat until it looks right. He would like the first delivery to have already been through those rounds.

A Claude Skill can embed iteration as a process inside the Skill, replacing several rounds of prompting. It can also contain quality-standard questions that force Claude to evaluate its work against standards and benchmarks. The technique is used to make Claude reject generic choices and opt for more creative, unique design decisions. Joon turns on code execution and file creation in Settings > Capabilities > Skills, then asks Claude to build a design Skill with a checklist of questions to ask before delivering and a systematic refinement process.